**Whenever a block says `"truncated": true` in a Compliance API local session transcript, I refetch with bigger limits. Some blocks never change. What am I missing?**

The flag has several causes, and the byte caps address only one. A `tool_use` or `tool_result` block cut by `tool_use_input_max_bytes` or `tool_result_max_bytes` is cut on a character boundary and gains a suffix such as `…[truncated; pass tool_result_max_bytes=-1 for the server max]`. Raising the cap helps there, up to about 1 MiB per string.

A `text` block has a fixed cap of about 1 MiB that no parameter raises, and it carries the flag when it reaches that bound. Marker messages and client-asserted messages also open with a bracketed explanatory `text` block flagged the same way, such as `[system prompt content not shown]`. Refetching changes neither of those.